The stock move explainer and security screening are two capabilities of the Omega Point connector for Claude. The explainer addresses why a name, meaning a stock, moved today or over a window of time, and it draws on factor decomposition plus live news. Security screening is a search tool: it finds securities by their factor, thematic and risk characteristics.